The install finished a minute ago, and Mei, who edits a hobby website in VS Code, is looking at an editor that seems unchanged. She isn't sure whether something else has to be downloaded before she can ask Claude anything.

After installing the Claude Code extension in VS Code or Cursor, the next step is to open Claude Code and sign in. The VS Code extension carries its own copy of Claude Code for the chat panel. Mei opens any file in VS Code and clicks the Claude icon, an orange starburst at the top right of the editor. If the panel shows a sign-in screen, she clicks **Claude.ai subscription** for a Claude plan that includes Claude Code, or **Anthropic Console** if she pays for API usage, and completes the sign-in in her browser.